Sofia, a product manager, uses a private one-to-one chat with Claude in Slack every day to draft updates. When her company announces that Claude now has one shared identity for the team, she wonders whether her private chats will start running under that team identity, and whether she must link her account again.

Neither happens. After the switch to Claude Tag, one-to-one direct messages still run on the user's own claude.ai account, exactly as they did before. The shared identity applies to channels. Because Sofia had already linked her claude.ai account, she keeps that connection, and it is what powers her DMs. She has nothing to redo for her private chats; the difference shows up when she mentions `@Claude` in a channel, where Claude acts as the team's agent.